Before writing any integration code, a solutions consultant named Hana likes to see real output in her terminal. She wants a quick look at the events recorded for her company's Anthropic organization, such as API key creations and spend limit changes.

Anthropic's Compliance API lists these activities at `GET /v1/compliance/activities`, and one curl command with two headers is the documented example:

```bash
curl https://api.anthropic.com/v1/compliance/activities \
    -H 'anthropic-version: 2026-10-21' \
    -H "Authorization: Bearer $ANTHROPIC_COMPLIANCE_API_KEY"
```

The first header sets `anthropic-version` to `2026-10-21`, and the second passes the key held in `ANTHROPIC_COMPLIANCE_API_KEY`. The command sends no query parameters. It returns a paginated list for the authenticated tenant, meaning the caller's parent organization, or the organization itself when it has no parent. Hana will find the activities in the response's `data` array.